Event history read through `events.list()` after a Claude Managed Agents reconnect contains calls in three conditions, and each gets its own treatment:

- A call that already has a result is not started.
- A call that the client's own record shows it started is not started again.
- Any remaining call is answered.

The middle group depends on the client keeping a record of the calls it has begun. Async tools come with separate reconnection guidance.